**Inserting a tool at the front of the array breaks caching**

An application on the Claude API discovers halfway through a conversation that a refund tool is needed and puts it at the start of the tools array. The prompt cache then breaks, and the prepended tool is the likely culprit. A better design leaves the array alone after the conversation begins: the refund tool is declared on request one, and tool search loads it inline. The flag that marks the tool for this treatment is `defer_loading: true`.